**I inherited a workbook that crawls whenever Claude for M365 touches it. It doesn't look that big to me. How can I tell what's weighing it down?**

Excel has two built-in tools for this check. Open Review, Workbook Statistics to see counts of cells, formulas, and objects in the file. Those counts can reveal more content than the visible tables suggest. Next, go to Home, Find & Select, Selection Pane, which helps you find hidden shapes and pictures that you would not notice by scrolling.

It is worth doing both before you give Claude for M365 a big task. The add-in runs its steps inside Excel, and very large ranges, many shapes, or heavy formulas can make the app slow down or stop responding.